**One of our customers asked what happens when they remove an employee from their Claude organization. I told them access to our connector is cut off instantly under Enterprise Managed Auth. Was I right?**

Not quite. Enterprise Managed Auth (auto-connect on Claude Team and Enterprise plans) works by exchanging identity assertions, which are signed JWTs, for access tokens. When a user is removed from the customer's Claude organization, Claude stops signing Claude-issued assertions for that person.

Access tokens that your authorization server already issued stay valid, however. The token lifetime is what bounds how long the removed user keeps access. A short lifetime such as one hour keeps that window small, and it works for active users because Claude exchanges a new assertion on expiry without any interaction.